**Q: Filling in `latency_s` for a Claude agent eval. Whole task or first call?**

It depends on which wait you chose as the latency metric. In a latency-focused eval hill-climb, each result row's `latency_s` holds that task's value on that wait:

- **Time to finish:** record the seconds for the whole task.
- **A first-token metric:** record the value from the task's first call.

Take an agent task that makes four model calls. If you are optimizing time to finish, `latency_s` covers the entire task from start to end. If you are optimizing a first-token metric, only the first of the four calls supplies the number. Settle the metric first, then fill every row according to it.